**Apart from the comment, what else do I give up by clearing a live attestation?**

Two things. First, clearing on the Security posture page in claude.ai ends the attestation if it is still in effect, regardless of any end date ahead of it. Second, you may be unable to replace it: after a clear, the page does not always offer a way to attest on that control again. A plan to clear the attestation and immediately enter a fresh one can therefore leave you with nothing in effect on the control. Both costs come on top of the one you already know about, the irreversible deletion of the attestation's comment, which includes a comment you cannot see.